# Decision guide: do you need to turn on Claude Code's gateway hint headers?

Gateway hint headers are facts about an individual request that a gateway or router can use to schedule it, cache it, or attribute it. They need Claude Code v2.1.273 or later. They contain no prompt text and no file contents, and all values are printable ASCII.

**Would the hints help?** They would if your gateway needs to tell kinds of traffic apart. With hints on, every request carries `x-claude-code-request-class`:

| Value | Request |
| :- | :- |
| `main` | A turn of the main conversation |
| `subagent` | A subagent's turn |
| `workflow` | An agent running inside a workflow |
| `compaction` | The summarization request that compacts a conversation |
| `auxiliary` | Side requests such as session titles, classifiers, and summaries |

**Where does Claude Code send its requests?**

* *Straight to the Anthropic API.* The headers go out by default.
* *To a custom base URL.* The headers are off, because a proxy that rejects unknown headers would fail the request. Set `CLAUDE_CODE_GATEWAY_HINT_HEADERS=1` for your developers to receive them. The `env` block of managed settings is one place to set it.
* *To any other backend*, including Amazon Bedrock, Google Cloud's Agent Platform, Microsoft Foundry, and Claude Platform on AWS. The headers are sent only when `CLAUDE_CODE_GATEWAY_HINT_HEADERS=1` is set.

**Do you want them gone entirely?** A value of `0` for `CLAUDE_CODE_GATEWAY_HINT_HEADERS` stops them on every kind of connection, including the direct one.